**`terminal_slash_commands`**

`terminal_slash_commands` is an optional string array on `SDKSystemMessage`, the TypeScript Agent SDK's system initialization message. It names those entries of `slash_commands` whose interface is bound to the local terminal, with `exit` as an example. Listed commands are not disabled, and an application can send them just like any other entry in `slash_commands`. The field is there so that a remote or mobile client can hide them from its command menus. It appears only when it has entries, and it needs Agent SDK v0.3.229 or later.

```typescript
slash_commands: string[];
terminal_slash_commands?: string[];
```